Live progress from a Claude Managed Agents session reaches a PHP program as server-sent events, abbreviated SSE. The program obtains a stream object for the session, loops over it with `foreach ($stream as $event)`, breaks out when it has no more reason to listen, and then runs `$stream->close()`. The stream object comes from the beta method `streamStream()`, which needs a streaming HTTP transporter instead of the default client:

```php
$stream = $client->beta->sessions->events->streamStream(
    $session->id,
    requestOptions: ['transporter' => new GuzzleHttp\Client(['stream' => true])],
);
```